When an email will be queued in Salesloft for a rep to review and send, changes to its wording belong in Salesloft, not in the Common Room run. Claude is therefore instructed to treat any drafts as nothing more than a preview, leave messages out of the run, and direct the seller to make edits in Salesloft ahead of sending. This rule covers the Salesloft AI email task destination and is set by the contact-actions skill of the partner-built Common Room plugin in Anthropic's knowledge-work-plugins repository.